Ravi's code-review subagent in Claude Code, a helper with its own system prompt, rediscovers the same quirks of his repository on every run. He has been pasting its earlier findings back into its prompt by hand.

One frontmatter line in the subagent's file gives it somewhere to keep notes:

```yaml
memory: project
```

Subagents with this setting get a dedicated memory directory under `.claude/agent-memory/` while auto memory is on. Auto memory is the feature through which Claude saves notes across sessions, so it must be on for this to work. Each subagent reads and writes its own `.claude/agent-memory/<agent-name>/MEMORY.md`.

These notes are separate from the main session's auto memory, which lives in `~/.claude/projects/`. Ravi's reviewer therefore builds its own record, distinct from what Claude saves in his main conversation.